**Briefing: Structured Outputs v2 on Claude Opus 5.6 and Claude Sonnet 5.6**

On Dec 21, 2026, Anthropic posted an entry in its claude.com changelog titled "Structured outputs change on Claude Opus 5.6 and Claude Sonnet 5.6." It was filed under Engineering and addressed to API accounts. Its central message was that structured outputs no longer guarantee a schema match on these two models, and that developers should update their apps before they switch to them.

**What changed.** Both models use Structured Outputs v2. Anthropic calls this a breaking change: the API no longer guarantees that a response matches the schema, meaning the structure that the developer specified for the output.

**What it covers.** The change reaches two features, JSON outputs and strict tool use. Neither carries the guarantee on Claude Opus 5.6 or Claude Sonnet 5.6.

**How a failure shows up.** When a response from either model can't match the schema, it ends with a new stop reason, which is the value that reports why a response ended. The new value is `schema_enforcement_failed`. Amazon Bedrock was an exception at the time of the announcement: there, the developer received a 400 error instead of the stop reason, an arrangement Anthropic described as holding "for now."